A ride-dispatch assistant for taxi cooperatives never stops sending requests. Its engineers figure that if they flip on the new protections in place, any hole in the record of Anthropic staff access will close after a short while.

In a busy workspace the hole can last. Access Transparency, the Compliance API record of access to your data by Anthropic personnel, turns on when Enterprise Frontier Safeguards (EFS) is turned on for a workspace, among other triggers. If that workspace already carries traffic, requests sent soon after Access Transparency turns on can stay uncovered for as long as they're kept.

Moving the dispatch traffic to a new workspace avoids this lasting gap. Recording in a new workspace can still start up to 2 hours after Access Transparency turns on. These rules apply to organizations carrying EFS customers' traffic on Claude Platform, Claude Platform on AWS, and Claude Models on Google Cloud (Anthropic managed).